**Getting Claude API reference material into a Claude Code session**

*I'm building an app on the Claude API and keep pasting docs into Claude Code. Does it ship with something for this?*

It does: the bundled `/claude-api` skill loads reference material for the Claude API and Managed Agents, matched to your project's language. It also accepts an optional subcommand:

- `migrate`
- `upgrade`
- `api-version`
- `managed-agents-onboard`
- `managed-agents-secure`
- `prompt-audit`
- `harness-audit`
- `cost-optimize`
- `latency-optimize`
- `build-eval`
- `hillclimb`
- `preserved-thinking-migration`

Put the subcommand after the skill name, as in `/claude-api migrate`. Subcommands have Claude Code version requirements, so check which version a subcommand needs before you depend on it.